Marisol runs a small software consultancy. From her desktop chat window she asks a hosted agent to fix a bug in a client's repository, and she wants to know where the edits are actually made.

She is using the TypeScript MCP server quickstart in Anthropic's claude-quickstarts repository (`managed-agents/mcp-server-typescript`), which lets Claude Desktop call Claude Managed Agents as tools. Its model is that Claude Desktop is the frontend and Managed Agents is the backend. The Claude she types to is a relay with three steps: it calls `send_message` with her words, calls `wait_for_idle` to block until the managed agent finishes, and then shows her the reply.

The work itself, meaning tool use, code execution and repo edits, happens in the Managed Agents session, not in Desktop. Her bug fix therefore runs in that session, and Desktop displays the result.